`client.beta.messages.tool_runner()` is the tool runner in the Anthropic Ruby SDK. It lives under the `beta` namespace of an `Anthropic::Client` instance because the feature is in beta. The Ruby SDK as a whole supports the Claude API, so ordinary message requests and this beta helper come from one library. The Agent SDK is a separate offering, and it is not yet available for Ruby.

```ruby
client.beta.messages.tool_runner()
```